A sixth-grade teacher whose school adopted Illustrative Mathematics (IM) wants a generated lesson to use the classroom routines that her students already know.

Once a lesson is IM-confirmed, meaning IM signals appeared in the conversation, the math reference of Anthropic's `k12-lesson-plan-creation` skill tells Claude to apply IM-specific features. The discourse routines are *Compare and Connect*, *Stronger and Clearer Each Time* and *Think-Pair-Share*.

For MLRs, IM's numbered routines, Claude uses recommendations from the Learning Commons Knowledge Graph. Otherwise the defaults are MLR 2 (Collect and Display) in the Explore phase, MLR 7 (Compare and Connect) in the Discuss phase, and MLR 8 (Discussion Supports) where discussion needs support.

The plan also names 2–3 mathematical practices (SMPs) verbatim in Section 1, "At a glance", and keeps the tone teacher-friendly rather than academic.